When a developer switches a Claude Managed Agents (beta) session from plain conversation to an outcome, meaning work that a grader scores against a rubric, the place to look for events stays the same. The grader's start, heartbeat and end events (the `span.outcome_evaluation_*` types) sit next to the `agent.*` and `session.*` events that the client was already reading. That shared channel is the standard event stream, which a client reads with either `sessions.events.stream` or `sessions.events.list`.